Calling `WithOptions` is possible on any client and on any service in the Anthropic C# SDK for the Claude API. The modified configuration it produces runs on the same connection and thread pools as the original. A C# `with` expression can build the new options from the existing ones:

```csharp
var message = await client
    .WithOptions(options =>
        options with { Timeout = TimeSpan.FromSeconds(42) }
    )
    .Messages.Create(parameters);
```